**Q: Reviewing a Helm chart for Claude API federation. No service account ID anywhere. Bug?**

That omission is fine. In Claude Platform's Workload Identity Federation (WIF), where a workload trades its identity provider's JWT for a short-lived Anthropic token, the federation rule has a target service account, and the rule decides which account the token acts as. So the Anthropic SDK's `ANTHROPIC_SERVICE_ACCOUNT_ID` variable is optional, and so is the `service_account_id` field in the `POST /v1/oauth/token` body.

If someone adds it to the chart later, check the value. It has to be the tagged ID (`svac_...`) of the rule's own target service account. You cannot use it to make the token act as a different account.